**Worked Example: Checking a Garbled 720p Frame from the Zoom Windows Meeting SDK**

Suppose frames captured at 1280x720 through the Zoom Windows Meeting SDK look wrong when displayed. The raw video capture guide in the Zoom plugin for Claude, part of Anthropic's knowledge-work-plugins repository, gives five checks for corrupted frames, applied below to these dimensions.

1. **Format.** The SDK delivers YUV420 (I420), made of three planes called Y, U and V. Code that treats the bytes as RGB is reading them incorrectly.
2. **Total size.** The rule is `width * height * 1.5` bytes. Here, 1280 × 720 × 1.5 = 1,382,400 bytes, which agrees with the guide's figure of 1.38 MB per 720p frame.
3. **Plane order.** Y comes first, then U, then V, both when writing and when reading.
4. **Plane size.** U and V are a quarter size each, not half. With 1280 × 720 = 921,600 bytes for Y, each of the other two takes 230,400 bytes, and the three add up to 1,382,400.
5. **Rotation.** The code must handle rotation correctly.

To verify the format, the guide suggests saving the raw YUV data and playing it with ffplay.

Frames captured in alpha channel mode, a background removal feature for meeting hosts who hold a raw streaming token, expose one more buffer through `GetAlphaBuffer()`. It holds a grayscale mask and is read differently from the picture planes. White (255) means foreground, the participant's body. Black (0) means background to be removed, and gray values handle edge blending.